**Q: Updated a federation rule via the Claude API. How do I confirm which identity it mints tokens for?**

Read the `target` object in the response from the beta Update Federation Rule endpoint (`POST /v1/organizations/federation_rules/{federation_rule_id}`). It has `type` set to `"service_account"`, a `service_account_id` and a `service_account_name`. In the example response the ID is prefixed `svac_`:

```json
{
  "target": {
    "service_account_id": "svac_01SDCCSbTxrXDpWc1phhtcfK",
    "type": "service_account",
    "service_account_name": "service_account_name"
  }
}
```

A federation rule evaluates its match conditions and mints an OAuth access token for this target, which is currently always a `service_account` target. Setting `target` in an update replaces the whole object. The service account you reference must exist in your organization, and an invalid reference is rejected with a 400 error.